**Short-lived tokens without interrupting a long spreadsheet session**

A budget analyst works in Claude for Excel all afternoon through her company's LLM gateway. The IT team issues tokens that expire partway through such sessions and wants her never to paste a new one.

A bootstrap endpoint solves this. It is an endpoint that supplies the add-in's gateway configuration, and its response declares an expiry. When a Claude Office add-in (Excel, PowerPoint, Word or Outlook) gets its configuration this way, it keeps the token current with no action from the user. About five minutes before the declared expiry, the add-in calls the bootstrap endpoint again and applies the returned token to the session already running.

The analyst stays signed in and keeps working. This behavior depends on the bootstrap endpoint: a gateway token entered manually in the add-in UI does not refresh automatically.